**Who sets the depth of thought? From budgets to effort**

Extended thinking gives Claude room to reason before it answers. Across model generations, control over the amount of reasoning has taken different forms, and the Anthropic PHP SDK exposes each of them.

On older models the developer supplies a number. The request carries `thinking: ['type' => 'enabled', 'budgetTokens' => N]`, and N must be 1024 or more while remaining smaller than `maxTokens`.

From Claude 4.6 onward the recommended mode is adaptive thinking, written `thinking: ['type' => 'adaptive']`. Claude then judges for itself whether to think and for how long. This advice covers Opus 4.6+, Sonnet 4.6+ and Fable / Mythos 5/5.1/5.2. The budget's status varies within that group. Opus 4.6 and Sonnet 4.6 mark it as deprecated. Opus 4.7+, Sonnet 5+ and the Fable and Mythos versions just listed have dropped it altogether, and a request that includes it fails with a 400.

Claude Opus 5.5, Opus 5.6 and Sonnet 5.6 go one step further, since thinking is always on. They refuse a budget and they refuse `['type' => 'disabled']`, both with a 400. What remains for the developer is effort, a setting passed in `outputConfig:` that controls how deeply these models think.

Effort has a default that depends on the model:

| Model | Default effort |
|---|---|
| Claude Opus 5 | `high` |
| Claude Opus 5.5 | `medium` |
| Claude Opus 5.6 | `medium` |
| Claude Sonnet 5.6 | `medium` |

A PHP application that never sets effort therefore runs at `high` on Opus 5 and at `medium` once its model changes to Opus 5.5, Opus 5.6 or Sonnet 5.6.